A user group's @handle written as plain text in Slack reaches nobody, while a real mention of the group notifies its members. That distinction affects anyone trying to reach an on-call rotation or similar group by tagging Claude in through Claude Tag. Asking Claude only to include the handle can end in the plain-text version. Ask Claude to notify the group instead, so that it posts a mention and Slack sends the notifications.